**Latency budget: when to use it**

A latency budget is a second number on the clock line that every agent in a lead-and-helpers Claude team sees before each turn, for example `[elapsed 252s / 600s]`. No prompt text accompanies it. The Claude Cookbook notebook "Multi-agent teams under latency pressure and budgets" recommends a budget over latency pressure (a one-sentence reminder that time matters) when you have a latency target in mind and want the team to pace itself against it. The notebook defaults to `claude-fable-5-1` and has not been fully tested on Claude Opus 5 and earlier models.